**Each step up doubles the base price**

Starting at $2 input and $10 output per million tokens, base prices double to $4 / $20 and double again to $8 / $40. Those steps correspond to Claude Sonnet 5.6, Claude Opus 5.6, and Claude Fable 5.2. Sonnet 5.6 is rated Fast, and the other two are rated Moderate. Paying more does not buy a bigger window: each matches Claude Haiku 5.5's 1M token context and 128K max output.